As a feature, Managed Agents webhooks on Claude Platform have a fixed sender and a fixed receiver. Anthropic sends, and your HTTPS endpoint receives. The messages are notifications about session state and vault state, such as `session.status_idled` or `vault_credential.refresh_failed`. Nothing flows the other way through this channel, and it offers no means of triggering a session. Starting one remains the job of your own code calling `sessions.create()`.